**What exactly does it add?**

Ingrid writes onboarding notes for a product team of designers and developers. A teammate has proposed linking their design tool to Claude, and she wants her notes to include a complete, correctly spelled inventory of what the link provides.

The Figma connector for Claude, which is the Figma MCP server, provides nine tools. Its Claude marketplace listing names them in this order:

- `generate_diagram`
- `get_design_context`
- `get_screenshot`
- `get_metadata`
- `create_design_system_rules`
- `get_variable_defs`
- `get_code_connect_map`
- `get_figjam`
- `whoami`

Six of the nine names begin with `get_`, while `generate_diagram`, `create_design_system_rules` and `whoami` are the exceptions. Ingrid copies the list into her notes and includes the one caveat that the listing attaches to a tool: `get_screenshot` currently returns only a description of screenshots in Figma when called in Claude and Claude Code.